A team has a Kubernetes cluster and one Model Context Protocol (MCP) server running privately, so two requirements are met; a VM with Docker and Docker Compose would have served in place of the cluster. Three remain: a way to authenticate to the Tunnels API (programmatic or manual), the required outbound connectivity, and the tunnel itself, created in the Claude Console, through the API, or at install time by the Helm chart's setup hook. Together these five items are the prerequisites for MCP tunnels on Claude Platform, a research preview.